The program that downloads files from a Claude Managed Agents (beta) session did not necessarily pick their names: each `Filename` came from the agent or from whoever uploaded the file. For that reason, code written with the Anthropic Go SDK keeps `Filename` out of disk paths and can still print it for reference. Files go into a folder such as `session_files/<session ID>`, each saved under its file ID, `f.ID`.

```go
outDir := filepath.Join("session_files", session.ID)
if err := os.MkdirAll(outDir, 0o755); err != nil {
    panic(err)
}
path := filepath.Join(outDir, f.ID)
fmt.Printf("%q -> %s\n", f.Filename, path)
```